Detecting that a Claude Managed Agents session has hit its budget is best done with two signals: the session stops with `stop_reason: budget_reached`, or sending `user.message` returns a 400. Comparing the reported spend with the cap is unreliable, and the two can match while the session keeps working. Enforcement uses exact amounts, whereas the reported figure is rounded to the nearest cent and may be half a cent high or low. That rounded figure is `list_cost`.